An IT administrator at a logistics firm on Claude Enterprise has found a collection of plugins published openly on GitHub. His routine so far is to download the project as a zip file and upload it for a check each time he wants to see whether it would load into claude.ai.

The Plugins API has two validation endpoints for plugin marketplaces, which are plugin collections described by a `marketplace.json` file. Validate Plugin Marketplace Archive (`POST /v1/organizations/plugin_marketplaces/validate_archive`) is meant for a marketplace uploaded as a `.zip`. For a marketplace that lives in a public GitHub repository, the endpoint to call is Validate Plugin Marketplace Repository, so he should switch to that one for this collection. The two endpoints share one rate limit of 10 requests per minute per organization.